A staff engineer works in a technology stack that AI assistants have often misread. His senior colleagues ignore automated comments because too many were noise, and he is looking for testimony from a team in a similar position.

Brex is one of the enterprise customers of Greptile, whose AI agents review pull requests with full codebase context and are built on the Claude Agent SDK. Jarrod Ruhdland, Principal Engineer at Brex, gave this account in Anthropic's case study: "Despite having a tech stack that has repeatedly proven difficult for AI to grasp, Greptile has delivered consistent review insights with a good signal-to-noise ratio that has won over even our most discerning engineers." Signal-to-noise ratio here means the balance of useful findings to unhelpful ones. The assessment is Ruhdland's and describes Brex's own experience with Greptile.